Three verdicts are available when a quick legal question is triaged in the product-legal plugin of anthropics/claude-for-legal: ✅ Fine, ⚠️ Needs a look and 🛑 Hold. Each is meant to arrive within a minute, with a single sentence giving the reason, and the two non-fine verdicts must also say what happens next. A user gets such a verdict by passing the question in quotes to the `is-this-a-problem` skill, as in this example about logos:

```
/product-legal:is-this-a-problem "Can we use customer logos on the pricing page?"
```